**Q: An instruction I sent as a mid-conversation system message is now obsolete, and it has a typo too. Clean it up?**

Leave it exactly as written. On Claude models with preserved thinking, such as Claude Mythos 5.2, deleting or rewording a `role: "system"` message invalidates the thinking after it. The request then fails the prefix check and can get a 400 error. If the instruction has changed, append a new system message after the newest user message and keep both for the rest of the conversation.

Since ordinary system messages stay permanently, send one only when something has actually changed. A reminder meant for just one turn is handled differently: send a system message that clears itself. All of this applies to models that accept system messages.